**I've been reading `session.status` as the coordinator's own state. A colleague says that's wrong for multiagent sessions. Who's right?**

Your colleague is. In Claude Managed Agents (beta), session status aggregates the statuses of the session's threads: if any thread is `running`, `session.status` is `running`. The coordinator and each subagent it delegates to have separate threads, so a single busy subagent is enough to keep the whole session in that state. To see which thread is responsible, list them and read each `status`, which is `running`, `idle`, `rescheduling` or `terminated`. In the Python SDK:

```python
client.beta.sessions.threads.list(session_id)
```

The result includes the primary thread, recognizable by its null `parent_thread_id`.